**Choosing between Claude Platform on AWS and Amazon Bedrock (bedrock-runtime) for a browsing agent. Is there any difference in which models I'd get?**

Mythos is the difference. The browser use tool, which lets Claude read and operate webpages in a browser you run, lists no Claude Mythos model on Claude Platform on AWS. Amazon Bedrock (bedrock-runtime) lists two of them, Claude Mythos 5.2 and Claude Mythos 5.1.

Otherwise the two Messages API lists match: both include Claude Fable 5.2, 5.1, and 5; Claude Opus 5.6, 5.5, 5, and 4.8; Claude Sonnet 5.6, 5.5, and 5; and Claude Haiku 5.5. An agent that depends on Claude Mythos 5.2 or 5.1 therefore belongs on bedrock-runtime out of these two. Neither one lists Claude Mythos 5.